Whom should you line up on the cloud side before linking an account to your Anthropic organization? The short setup that grants verification access is run by an admin of the cloud account, and the title varies. A Google Cloud project needs a project owner. A Microsoft Azure subscription needs a directory admin and subscription owner. An AWS account needs an account admin. Arrange this before you begin in the Verification Portal.